# Decision guide: exposing the self-hosted Agent Proxy in Kubernetes

Claude Code's self-hosted Agent Proxy is in public beta. Runners, which host Claude Code sessions, register through it by default. Three choices shape how it's exposed when it runs in a pod.

## Where do the runners live?

| Runner location | What to put in front of the proxy |
|---|---|
| Same cluster | A `ClusterIP` Service, on port 8443 in Anthropic's example |
| Outside the cluster | An internal load balancer in place of the `ClusterIP` Service |

Anthropic's example also gives the proxy its own namespace, `agent-proxy`, and a ServiceAccount with `automountServiceAccountToken: false`.

## One replica or several?

Both are supported, and several replicas can share one Agent Proxy key. With `/readyz` as the readiness probe, the count decides one Service field:

| Replicas | `publishNotReadyAddresses` |
|---|---|
| One | `true` |
| Several | Leave the field out |

Choosing several also means keeping them identical. Any session can reach any replica behind the Service or load balancer. Give all of them the same interception certificate authority (CA), listener certificate, proxy settings, secrets file, and request hook.

## Should sessions use the pod's cloud identity?

A session that uses the pod's cloud identity gains whatever that identity is permitted to do. Allow this only after you apply the proxy's cloud identity limits and turn on its best-effort blocks on dangerous cloud calls.

Whichever way you answer, the limits that protect an Agent Proxy VM and its disk still hold. They cover each cluster and cloud account that hosts the proxy, a runner, or the orchestrator that starts runners.